`betaTool()` defines type-safe tools without Zod for the beta tool runner in the Anthropic TypeScript SDK, the helper that executes tools Claude calls. It is imported from `@anthropic-ai/sdk/helpers/beta/json-schema` and takes `name`, `description`, `run`, and an `inputSchema` written in JSON Schema with `type`, `properties`, and `required`.

```typescript
import { betaTool } from "@anthropic-ai/sdk/helpers/beta/json-schema";

const calculateSumTool = betaTool({
  name: "calculate_sum",
  description: "Add two numbers together",
  inputSchema: {
    type: "object",
    properties: {
      a: { type: "number", description: "First number" },
      b: { type: "number", description: "Second number" }
    },
    required: ["a", "b"]
  },
  run: async (input) => {
    return String(input.a + input.b);
  }
});
```